Before each run of his analysis job, Kwame renames his `.claude` folders so the agent won't read his personal configuration, then renames them back afterward.

The Python Agent SDK makes that shuffle unnecessary. Passing an empty list to `setting_sources` stops it from loading user, project, or local settings from disk:

```python
import asyncio
from claude_agent_sdk import query, ClaudeAgentOptions


async def main():
    async for message in query(
        prompt="Analyze this code",
        options=ClaudeAgentOptions(setting_sources=[]),
    ):
        print(message)


asyncio.run(main())
```

Kwame should check his installed version first. In Python SDK 0.1.59 and earlier, an empty list was treated the same as omitting the option, so `setting_sources=[]` did not disable filesystem settings, and he needs a newer release for it to take effect. The TypeScript SDK is not affected. Even on a newer release, managed policy and some other inputs load independently of `setting_sources`.